"The delete was not run, and nothing was deleted." is the message for Compliance API error code `deletion_not_run`, a 503 `overloaded_error` with the code in `error.details.error_code`. It applies to two calls in the new projects experience:

```text
DELETE /v1/compliance/apps/projects/{project_id}
DELETE /v1/compliance/apps/chats/files/{claude_file_id}
```

The first targets a project, the second one of its files. The failing request removed nothing, although an earlier request for the same project might have deleted some of its sessions.